`block.type` is the field to check when reading a Claude Opus 5.6 response in the Python SDK. The `content` of a Messages API response is a list of blocks, and `thinking` blocks can come ahead of the `text` blocks. Filtering on the type prints only the text:

```python
client = anthropic.Anthropic()

response = client.messages.create(
    model="claude-opus-5-6",
    max_tokens=4096,
    messages=[
        {
            "role": "user",
            "content": "Analyze the trade-offs between microservices and monolithic architectures",
        }
    ],
    output_config={"effort": "medium"},
)

for block in response.content:
    if block.type == "text":
        print(block.text)
```